# The tunnel certificate object in the Claude API's Tunnels API

In the Tunnels API, a CA (certificate authority) certificate attached to a tunnel is represented by a `BetaTunnelCertificate` object. The Archive Tunnel Certificate endpoint returns this object after it removes a certificate from the set Anthropic trusts for the tunnel.

A successful archive request has status 200, and its JSON body holds seven fields. Three of them are timestamps written like `2019-12-27T18:11:19.117Z`: `created_at`, `expires_at` and `archived_at`. Three more are `id`, `tunnel_id` and `fingerprint`. The seventh, `type`, has the value `"tunnel_certificate"`. With placeholder values, the body looks like this:

```json
{
  "id": "id",
  "archived_at": "2019-12-27T18:11:19.117Z",
  "created_at": "2019-12-27T18:11:19.117Z",
  "expires_at": "2019-12-27T18:11:19.117Z",
  "fingerprint": "fingerprint",
  "tunnel_id": "tunnel_id",
  "type": "tunnel_certificate"
}
```

Code that parses this object depends on an API that is still in research preview. Two conditions come with that status. Requests must include the header `anthropic-beta: mcp-tunnels-2026-06-22`, and the API may change with no deprecation period, so a parser written today may need revision without a transition phase.

Developers may also meet an older family of tunnel endpoints, the Admin API routes at `/v1/organizations/tunnels`. Those have been superseded by the Tunnels API under `/v1/tunnels`, though they can still be called during a migration window. The object described here is the one returned by `POST /v1/tunnels/{tunnel_id}/certificates/{certificate_id}/archive` in the newer API.